**An `@` reference that fails to load a file**

If a Claude Code slash command does not pick up a file it references with `@`, three things deserve a look. The `@` syntax in the command file can be found with `grep '@'`, the target's existence confirmed with `ls -la`, and its permissions handled as follows:

```bash
chmod 644 /path/to/referenced/file
```

The command-development skill of the plugin-dev plugin, in the GitHub repository anthropics/claude-plugins-official, gives these checks in its `testing-strategies.md` reference.